An online marketplace uses Claude three ways: tagging product photos' captions, running an agent that resolves order mix-ups, and debugging a stubborn pricing service. Every call currently uses identical settings, and the simple tagging feels slow and expensive.

Three levels of the effort parameter, set with `output_config.effort` in the Claude Messages API, correspond to these workloads:

- `low` is the most efficient, with significant token savings and some loss of capability. It suits simpler tasks that need the best speed and lowest cost, such as subagents or the tagging job.
- `medium` gives moderate token savings for agentic tasks that must balance speed, cost and performance, like the order agent.
- `high` spends as many tokens as the task needs for excellent results, for complex reasoning, difficult coding and agentic tasks.

This mapping is a general guide. Where the recommended levels for a specific model differ, those recommendations win.